A manufacturer's maintenance assistant needs to run diagnostic scripts against servers that are reachable only from inside the company's VPC. Scripts launched anywhere else can't connect to them.

In Claude Managed Agents (beta), the agent loop runs on Anthropic's orchestration layer, while tools such as bash commands, file operations and code execute in a separate workspace. A self-hosted sandbox moves that tool execution into your own infrastructure or VPC. It takes three pieces:

- An environment created with `config:{type:"self_hosted"}`.
- The `ANTHROPIC_ENVIRONMENT_KEY`.
- A running worker, started either with the SDK's `EnvironmentWorker.run()` or from the `ant` CLI.

The CLI form is:

```
ant beta:worker poll
```

The manufacturer runs the worker on a machine inside the VPC, so the agent's diagnostic scripts execute where the servers can be reached.